# How to govern plugins and channels across a Claude Code organization

**1. Use a managed source.** The keys in this guide belong in managed settings, the policy an organization deploys to its developers, such as a `managed-settings.json` file. Claude Code reads them from nowhere else, so a copy in a user or project settings file does nothing. The same holds for `allowManagedHooksOnly`, which restricts which hooks run when `true`, and for `allowManagedPermissionRulesOnly`, which limits which permission rules from developers' settings apply. For any other key, the Scope column in the Claude Code settings reference index tells you whether it is managed-only.

**2. Set the marketplace rules.** `strictKnownMarketplaces` controls which plugin marketplace sources users can add and install plugins from, and `blockedMarketplaces` is a blocklist of sources. `pluginSuggestionMarketplaces` names the marketplaces whose plugins Claude Code may suggest in the terminal. To add your own wording to the plugin trust warning, set `pluginTrustMessage`, which is appended to it.

**3. Decide on `command` plugin sources.** Setting `disableCommandPluginSources` to `true` blocks them from Claude Code v2.1.229. From v2.1.238 it blocks marketplace `headersHelper` commands as well, unless managed settings themselves declare the marketplace. Left unset, the key follows `allowManagedHooksOnly`.

**4. Decide on channels.** Channel plugins push messages, and `channelsEnabled` allows channels for the organization. `allowedChannelPlugins` lists the channel plugins permitted to push. Once set, it replaces the default Anthropic allowlist, and it requires `channelsEnabled: true`.

```json
{
  "disableCommandPluginSources": true,
  "channelsEnabled": true
}
```

This file blocks `command` plugin sources and allows channels, and it leaves the default Anthropic allowlist in place.